Sometimes the task you give Claude Code has to mention one of its own background flags, for instance when you ask why background sessions start slowly. That wording reaches Claude unchanged: prompt text that names `--bg` or `--background` is passed along exactly as you wrote it. The same holds when your reply to a running background session is just `--bg`.

```bash
claude --bg "find out why --bg sessions are slow to start on this machine"
```

The result here is a single background session, meaning a conversation that runs with no terminal attached, and its prompt includes the quoted `--bg`.